Before a Monday rollout, Mei wants to know whether her company's plugin catalog will load properly. Her usual test has been to push the configuration to a spare laptop and see what gets installed.

Claude Desktop on 3P offers a direct check. In Claude Desktop 20.3155.0 or later, each plugin marketplace entry in the in-app configuration window has a **Validate** button. (A marketplace is the `marketplace.json` catalog that lists an organization's plugins.) When Mei opens **Plugins** and clicks **Validate** in the entry, Claude Desktop fetches the marketplace without installing anything and reports three things:

- why the marketplace can't load, if it can't
- which of its plugins Claude Desktop would leave out
- which plugin levels have no effect

Plugin levels are the per-plugin settings used when `installationPreference` is `"by_plugin"`. The form already validates the entry's fields, and **Validate** checks the marketplace that the entry points to.